**Two sign-ins that look alike**

Elena runs a remote MCP server that reads a user's calendar from an outside provider. She has two login problems: applications need permission to connect to her server, and her server needs permission to read each person's calendar. She hopes one "open this link" prompt can solve both.

The Model Context Protocol (specification 2026-07-28) assigns these to different mechanisms. The MCP client's access to the MCP server is handled by MCP authorization. URL mode elicitation, in which a server directs the user to an external URL, is not for that purpose. It applies when the MCP server needs to obtain sensitive information or third-party authorization on behalf of the user.

Elena therefore uses MCP authorization for clients connecting to her server, and an `elicitation/create` request with `mode: "url"` to send the user into the calendar provider's OAuth flow. Future protocol revisions may change URL mode.